Bar practice in Anthropic's claude-for-legal law-student plugin follows the student's study schedule when one is available. A session planned for the current day is respected, and so are any weak subjects marked for extra weight. The schedule is produced by the `study-plan` skill and saved at `~/.claude/plugins/config/claude-for-legal/law-student/study-plan.yaml`. The skill that picks it up, provided the file is present, is bar-prep-questions.